**Q: My CLAUDE.md has grown to about 600 lines. More detail should make Claude Code follow it better, right?**

Extra length can work against you. Once a CLAUDE.md passes 200 lines, it takes up more of the context window, and Claude's adherence to the instructions may drop. A 600-line file is well into that range.

Two different numbers are involved here. The 200-line mark is where context use and adherence become a concern, while 4 MiB is a hard cutoff: Claude Code skips a CLAUDE.md larger than that. To bring your file down, trim what isn't needed in every session, or move it into path-scoped rules, which load only when Claude works with matching files.